**I've worked with older Zoom apps that had a verification token, so I was planning to set `ZOOM_VERIFICATION_TOKEN` for my new webhook integration. That's still the recommended variable, isn't it?**

No. The webhooks reference in the Zoom plugin for Claude, a partner-built plugin in the anthropics/knowledge-work-plugins repository, marks `ZOOM_VERIFICATION_TOKEN` as "Legacy only." It is used for legacy endpoint verification, and its value comes from a legacy field in Zoom Marketplace that belongs to older app configurations. For current implementations, the reference says to prefer `ZOOM_WEBHOOK_SECRET`, which holds the Secret Token. That variable is the required one, it is used for HMAC signature verification of webhook payloads, and its value is in Zoom Marketplace under Event Subscriptions -> Secret Token.